**Switching between Manual and Auto on phone, web, and desktop**

To change whether Claude checks in before using connector tools that need approval, a phone user in Claude for iOS or Android taps **+** in the message box and opens the **Permission** row. There, **Automatically approve** corresponds to **Auto** and **Manually approve** corresponds to **Manual**. On claude.ai or the Claude desktop app, the entry point is a button in the message box labeled with whichever mode is active. For message boxes that include the setting, that button brings up the menu called **Permission mode**.